# Decision guide: changing delivery format with the brand-style skill

When an owner of Anthropic's Small Business plugin says "change how you give me reports" or "I want Word docs instead," the request belongs to the brand-style skill. The same skill handles "update my brand," "we rebranded," "change my colors," "make the reports match our new look" and anything else about the look or format of the plugin's deliverables. For a format change, its instructions to Claude branch as follows.

**Which value is stored?** The preference is written verbatim as one of `visual artifacts`, `docx`, `md`, `notion`, `canva` or `best for skill`. A request for Word docs becomes `docx`.

**Is the choice Notion?** This output needs the Notion connector, and Claude asks where in the workspace the pages should land.

**Is the choice Canva?** This output needs the Canva connector.
- If it is connected, Claude runs `list-brand-kits` and asks once which brand kit to apply. "None" is an allowed choice.
- If it is not connected, the brand kit question falls to the first skill that delivers to Canva.

**What is shown before saving?** Claude lists Website, Brand colors, Logo and Output preference. The Canva brand kit's name and id join the list when the preference is Canva.

**Has the owner said yes?** Until then, nothing is saved. After approval, Claude updates only those fields in the `## Business context` block, which holds the business profile, and takes the exact field names from `smb-onboard/reference/onboard-checklist.md`. Other fields are never touched, and nothing is overwritten silently.